A platform engineer at a game studio has chosen Claude Platform on AWS for Claude Desktop. Now he has to tell every laptop which region, workspace and key to use.

Claude Desktop v19.9903.0 (2026-12-10) added five string keys for MDM (device management through plist or registry):

- `inferenceAnthropicAwsRegion`: workspace region
- `inferenceAnthropicAwsWorkspaceId`: workspace ID
- `inferenceAnthropicAwsApiKey`: AWS API key
- `inferenceAnthropicGoogleCloudProjectId`: Google Cloud project ID
- `inferenceAnthropicGoogleCloudWorkspaceId`: Claude workspace ID

The first three are the AWS keys that he needs, and the last two are the Google Cloud keys. Some of his contractors' machines are not under MDM. For non-MDM users or Bootstrap (remote configuration), the same settings are written in JSON with this shape:

```json
{
  "inference": {
    "region": "<string>",
    "workspace": "<string>",
    "credential": {
      "apiKey": "<string>"
    },
    "projectId": "<string>"
  }
}
```